**Briefing: the Zoom plugin's Marketplace Publishing & ISV Guide**

The partner-built Zoom plugin in the GitHub repository anthropics/knowledge-work-plugins is a Claude plugin for planning, building and debugging Zoom integrations. Among the use cases of its general skill is the Marketplace Publishing & ISV Guide. It covers three subjects: building multi-tenant applications for the Zoom App Marketplace (one app serving many customers), handling multiple customer accounts, and the app review process.

Three of the plugin's skills are listed as needed. The general skill handles app configuration, zoom-rest-api handles multi-tenant API calls, and webhooks handles events per customer.

Zoom apps come in three types, according to the guide. An Account-level (Private) app is visible only to your own organization and is meant for internal tools. A User-managed (Public) app is for individual users and user-facing apps. An Admin-managed (Public) app is installed by organization admins and is meant for enterprise tools. Marketplace publishing means creating a Public app.

An app with many customers has to keep each customer's OAuth tokens and settings separately. The guide's example table for this is `zoom_installations`:

```sql
CREATE TABLE zoom_installations (
    id SERIAL PRIMARY KEY,
    account_id VARCHAR(255) UNIQUE NOT NULL,
    access_token TEXT NOT NULL,
    refresh_token TEXT NOT NULL,
    token_expires_at TIMESTAMP NOT NULL,
    installed_at TIMESTAMP DEFAULT NOW(),
    settings JSONB DEFAULT '{}'
);

CREATE INDEX idx_zoom_account ON zoom_installations(account_id);
```

Because `account_id` is unique, each account has at most one row. That row carries both tokens, the expiry time, an install time that defaults to `NOW()`, and a JSONB `settings` column. An index on `account_id` is created as well.